The Lovable plugin for Claude Code has safety prompts built in. According to its marketplace listing, the user is asked to confirm at three points: before build credits are spent, before an app is published to a public URL, and before any SQL is executed that writes data or alters the database schema. These prompts are part of the plugin, which connects Claude Code to Lovable's AI-powered app builder.